A data analyst who supports a research desk is asked to make the visuals for the pages that argue the case for a stock. She has been given no brief on which charts to draw or what type each should be.

The investment thesis pages of the initiating-coverage report template, in Anthropic's anthropics/financial-services repository, embed three charts. The TAM Growth Chart (TAM is total addressable market) is a stacked area chart showing market size evolution and the company's opportunity. The Competitive Positioning Matrix is a 2×2 chart showing the company vs. competitors on key dimensions. The Margin Expansion Pathway is a waterfall or line chart showing the path to margin improvement, so that one offers a choice of type.

The template requires charts to be generated as images with Python (matplotlib/plotly) before the Word document is created, and then embedded in it.